**What happens if two admins edit the Claude IP allowlist at the same time?**

My script reads the list, adds a range and writes it back. Could it wipe out a colleague's edit made in between?

**Answer:** A version check guards against that. Each call to the Claude API's beta Replace IP Allowlist endpoint (`POST /v1/organizations/ip_allowlist`) sends `ip_ranges_version`, the version string from the read or replace your change is based on. If the list has changed since then and your request would alter it, nothing is saved, and you get HTTP `409` with the error code `ip_allowlist_version_mismatch`. To recover, read the list again, apply your added range to that fresh copy, and send the request with the new `ip_ranges_version`.